**Telemetry calls in the Claude Code `diff` mod**

The Claude Code `diff` mod, which provides the `/diff` pane, makes two telemetry calls: `$.telemetry.log` and `$.telemetry.mark`. The `$.telemetry` noun, meaning that group of calls on the `$` object passed to hooks, belongs to the telemetry plugin rather than to `diff`. Where `$.telemetry` is absent, the rows that `diff` would record are dropped and nothing else changes.